New hires at Ingrid's accounting practice keep asking what the "format" option on the firm's MCP server does. The name alone could mean spreadsheets, invoices or fonts, so most of them avoid it.

The option is an MCP prompt, a pre-built instruction that the server provides to clients, and each prompt should carry a clear description so that users understand what it does. In a Python server the description goes in the `@mcp.prompt()` decorator, beside the name:

```python
@mcp.prompt(
    name="format",
    description="Rewrites the contents of the document in Markdown format."
)
```

That sentence states the action, the thing acted on and the output format. Ingrid can ask the server's developer to write a description this plain for every prompt the server defines.